A software engineer interviewing for a job at Postman wants to know whether the company's own staff work with the AI coding tools it connects to, or whether those are only for customers. Anthropic's case study on Postman answers this directly: Postman adopted Claude Code across its own engineering teams for daily API collaboration and testing.

That internal use is separate from what Postman ships to customers. On the product side, Claude models power Agent Mode, Postman's AI assistant for automating API workflows, and Postman built a Claude Code plugin, a Claude connector, and a Claude skill. The candidate can therefore see Claude in both roles at Postman, with Claude Code being the tool named for the engineers' day-to-day API work.